**Q: What advice did the ARIA team have for other builders after the Built with Opus 4.7 hackathon?**

Their advice was "Let Claude audit." Idriss Benguezzou, who built the factory-maintenance system ARIA (Adaptive Runtime Intelligence) with Adam Hnaien, recommended asking Claude to find whether anything is wrong with what you have already built before you build the next thing. In his words, "That loop is underrated." The order of steps is to finish a piece, ask Claude to look for problems in it, and only then start the following piece. ARIA won the Best Use of Claude Managed Agents prize, and the advice appeared in Anthropic's June 15, 2026 article on the hackathon winners.